**Is Get Bundle Repositories a complete picture of what a Claude Tag Bundle can reach?**

*I'd like to treat the response as our full inventory of repo access.*

It isn't complete. In the Claude Tag API, a beta for Claude Enterprise organizations, the read omits four kinds of access.

Two of them can be write access. One is access to a personal account's repositories. The other is access through a GitHub Enterprise host that uses a port other than 443 or that is set up twice.

The other two can return later. Access to a disconnected GitHub organization can work and be listed again if the connection is restored. Access to a repository that the GitHub App stopped reaching can do the same if the repository comes back.